Sonnet 3.5, Sonnet 3.7, Sonnet 4 (4.0) and Sonnet 4.5 are retired Claude models on the Claude API. Sonnet 3.5 retired on October 28, 2025, Sonnet 3.7 on February 19, 2026, Sonnet 4 on June 15, 2026, and Sonnet 4.5 on November 30, 2026. Sonnet 4.5's retirement applies to Anthropic-operated platforms; `bedrock-runtime` on Amazon Bedrock still serves it. Amazon Bedrock and Claude Models on Google Cloud (Google managed) set their own schedules. All four have `claude-sonnet-5-6` as the suggested replacement.